**Availability of the July 23, 2026 voice mode update**

The July 23, 2026 update to Claude's voice mode was released in beta for all chat users, on mobile, desktop and web. That update added Claude Opus and Claude Sonnet next to Claude Haiku, access to connected tools such as Gmail and Slack, and many more languages. Which models and how many tools a user gets depends on whether the plan is Free or paid.